**Valid values for `inferenceStreamIdleTimeoutSec`? Can I just max it out?**

The key takes an integer from 300 to 1,800 seconds and defaults to 300. It has been available in Claude Desktop on third-party (3P) since version 1.44121.1, and it works only with the gateway provider, where it adds waiting time for model output on a stream that sends only keep-alive pings.

You can set 1,800, but the Code tab won't use all of it. Sixteen minutes of silence ends a session on the Code tab, so any value above 900 has no further effect there.